For its podcast hosting service, a small studio wants Claude to write episode show notes from transcripts. Its other services already call models on Amazon Bedrock through `InvokeModel`, and the PHP publishing job should follow the same route.

`InvokeModel` is the API of Amazon Bedrock (`bedrock-runtime`), and the Anthropic PHP SDK reaches it through `Anthropic\Bedrock\Client`. Two static constructors are available for this class, `::fromEnvironment()` and `::withCredentials()`, and either one produces the client. The studio's job uses the first:

```php
$client = Anthropic\Bedrock\Client::fromEnvironment();
```

A similarly named class, `Anthropic\Bedrock\MantleClient`, belongs to Amazon Bedrock (`bedrock-mantle`) and is built with `new MantleClient(awsRegion: ...)`. The studio needs `InvokeModel`, so it keeps to `Anthropic\Bedrock\Client`.